# Decision Guide: Which Grafana Read Endpoint Answers the Question?

The mappings below come from the Grafana HTTP API reference in the grafana-api skill, part of the Grafana plugin in Anthropic's claude-tag-plugins repository.

**Is the instance up?** Use `GET /api/health`, which works without authentication and returns `{"database":"ok","version":"..."}`.

**Whose token is this?** `GET /api/user` shows the current user or service account, and `GET /api/org` shows the token's current org. For the default datasource or feature toggles, read `GET /api/frontend/settings`.

**Where is a dashboard or folder?** Use `GET /api/search`, setting `type` to `dash-db` or `dash-folder`. It filters on `query`, `starred`, `dashboardUIDs` and the repeatable `tag` and `folderUIDs`. It pages with `page` and a `limit` no higher than 5000, and it orders results by `sort` (`alpha-asc` or `alpha-desc`). `GET /api/search/sorting` reports the sort options available.

**What does a dashboard contain?** `GET /api/dashboards/uid/{uid}` puts the whole dashboard JSON in `.dashboard` and its folder, permissions and version in `.meta`. The method matters, since `DELETE` on that path removes the dashboard.

**What does a datasource's own API say?** `GET/POST /api/datasources/uid/{uid}/resources/{path}` proxies the call through Grafana. Prometheus examples are `.../resources/api/v1/metadata`, `.../resources/api/v1/label/__name__/values` and `.../resources/api/v1/series`.

**What about alerting?** Rule state is read from the Prometheus-compatible endpoints under `/api/prometheus/{am_name}/api/v1/`. Alertmanager-compatible endpoints are under `/api/alertmanager/{am_name}/api/v2/`, and unified-alerting provisioning is under `/api/v1/provisioning/`. Replace `{am_name}` with `grafana` for the built-in Alertmanager, or with an external Alertmanager's datasource UID.